Before filing an access request for `speed: "fast"` on the Claude API, a developer can open the Claude Console's Rate limits page to see the organization's limits. Once traffic is flowing, the `anthropic-fast-*` response headers show usage against those limits. The request may be unnecessary, but only for some models and only on qualifying usage tiers. In those cases the model comes with a default fast mode rate limit.